While writing the UI of an MCP App in TypeScript, a developer may need more than the basic methods of the `App` class, such as `app.connect()` and `app.callServerTool()`. The class also has methods that log, open URLs and update the model's context. For the complete SDK reference and API details of MCP Apps, the Model Context Protocol extension for interactive interfaces, the place to look is the API documentation at https://apps.extensions.modelcontextprotocol.io/api/.